Researching the FDA regulatory pathway for a new device or drug means looking in FDA's own databases. One Anthropic skill does this by going to explicit FDA database URLs instead of running generic web searches, covering 510(k), PMA, De Novo, Drugs@FDA, Orange Book and Purple Book. The lookups happen in Step 1 of its workflow, and its prerequisites list this FDA access as built in. It is the clinical-trial-protocol-skill from the anthropics/life-sciences repository on GitHub.